**Engaged** and **Scheduled** are two of the four categories that the Claude Tag analytics page (`claude.ai/analytics/claude-tag`) uses to split Slack channel spend. Engaged covers threads in which someone @-mentioned Claude, replied to Claude, or asked it for a reminder. Scheduled covers recurring scheduled work. Both are billed categories, so each shows an approximate share of channel spend for the chosen period. The remaining two categories are Proactive and Monitoring.